Some Managed Agents memory stores on Amazon Bedrock (Claude API beta) have an ARN of their own, and others were created without one and report null instead. Where it exists, this ARN names the store, not an IAM role, stays the same for good, and fits within 512 characters. Read it from the `resource_arn` field of the memory store object.